Sealed Safety Data, a category in the beta feature Enterprise Frontier Safeguards (EFS), contains prompts, responses, and model reasoning encrypted in Anthropic's format. Its retention period is up to 28 days. Counting begins when the customer sends the request. That starting point and that length are the same on Claude Platform, on Claude Platform on AWS, and on Claude Models on Google Cloud (Anthropic managed).